The example text for Section 7.2 of the NIH/FDA clinical trial protocol template in Anthropic's clinical-trial-protocol skill lists six reasons an investigator may discontinue or withdraw a participant. They are pregnancy; significant study intervention non-compliance; an adverse event, laboratory abnormality or other medical condition or situation making continued participation not in the participant's best interest; disease progression requiring discontinuation of the intervention; meeting an exclusion criterion, newly developed or not previously recognized, that precludes further participation; and being unable to receive the intervention for [x] days/weeks.